# Worked example: a salary-ratio question through a self-correcting SQL loop

The Claude Cookbook guide "Text to SQL with Claude" (September 23, 2024) builds a Python pipeline that turns plain-language questions into SQL for a SQLite database with `employees` and `departments` tables. Its last stage is a self-improvement loop: the SQL that Claude writes is executed, and any error message is returned to Claude with a request for a corrected query. The guide credits this loop with making a Text to SQL system far more reliable for real-world applications.

The notebook, which uses the Anthropic Python SDK and sets `MODEL_NAME = "claude-sonnet-5-5"`, tests the loop like this:

```python
user_query = "For each department, show the ratio of the highest paid employee's salary to the lowest paid employee's salary, but only for departments where this ratio is greater than 3"
final_sql, result = generate_prompt_with_self_improvement(user_query)
if final_sql:
    print(final_sql)
    display(result)
else:
    print("Failed to generate a valid SQL query.")
```

`generate_prompt_with_self_improvement` is the notebook's own function, and it returns a pair. The `if final_sql:` test is needed because the pair is `None, None` when every allowed attempt ends in an execution error.

In the published output no retry was needed. Attempt 1 executed successfully with this query:

```sql
SELECT 
    d.name,
    MAX(e.salary) / MIN(e.salary) as salary_ratio
FROM 
    departments d
    JOIN employees e ON d.id = e.department_id
GROUP BY 
    d.id, d.name
HAVING 
    MAX(e.salary) / MIN(e.salary) > 3;
```

The join attaches each employee to a department, `GROUP BY d.id, d.name` yields one row per department, and the `HAVING` clause keeps only groups whose ratio exceeds 3. Ten departments qualified in the test data, with ratios from 3.106824 for Engineering to 4.888909 for Legal.